Planning a quarter's work, the tech lead of a salon booking platform asks two questions. Can every one of its existing salons be registered with Anthropic as a separate customer? And can it be done in one script run?

On the Claude API, each salon would get a user profile, created with `POST /v1/user_profiles`. The answer to the first question is yes: an organization can hold any number of user profiles. The second depends on speed, because creating them is rate limited. Going over the limit returns a `429` error with a `retry-after` header, which the script should handle.

Before registering an existing customer base in bulk, contact your Anthropic account team, who can raise the limit for it. Store each returned ID as the script goes, since every create call makes a new profile.